**`APIConnectionError` has a different parent relationship in TypeScript and Python**

`APIConnectionError` signals a network failure on a Claude API call, and its place in an error chain depends on the Anthropic SDK. TypeScript defines it as a subclass of `APIError`, so its `instanceof` test has to run earlier, in this order:

1. `Anthropic.NotFoundError`
2. `Anthropic.RateLimitError`
3. `Anthropic.APIConnectionError`
4. `Anthropic.APIError`

Python makes it a sibling of the status-error class, which allows `except anthropic.APIConnectionError` to follow `except anthropic.APIStatusError`.